Allowing or denying a request from an empty message box was part of the 2026-12-01 update to Claude Desktop, v18.19841.1: Esc denied, and Cmd+Enter (macOS) or Ctrl+Enter (Windows and Linux) allowed. In most cases one press of that shortcut became enough to answer the approval card. The number keys came with a condition, since they responded to a tool's approval card only when keyboard focus was on the card.